**Where to find a Bedrock agent's own ARN**

An agent object in the Claude Managed Agents beta on Amazon Bedrock can contain several ARNs. The `role_arn` inside `execution_identity`, for example, points to an IAM role. One ARN refers to the agent as such, and it stays constant for the agent's life. Code that reads it should allow for null, which appears when the agent was created with no such ARN. That field is `resource_arn`.